A film festival's scheduling tool already reaches other Google Cloud APIs by acting as a designated service account, and its build jobs sign in through identity federation. The maintainer is adding synopsis drafting and wonders whether Claude will force a separate login scheme.

With Claude Models on Google Cloud (Anthropic managed), the Claude API run by Anthropic and reached through a Google Cloud project, no separate scheme is needed. Unless you pass a token provider or a credentials object, the SDK client gets its access token from Application Default Credentials (ADC), and any credential source that ADC supports works. That includes service account impersonation and Workload Identity Federation.

Configure either one as you would for any Google Cloud API, then create the client. In Python:

```python
from anthropic import AnthropicGoogleCloud

client = AnthropicGoogleCloud()
```

The calling identity still needs the IAM permission for the request, or Google Cloud returns HTTP 403.